A Python job that wants a Claude workspace at 2,000 requests per minute, with input tokens per minute back on the organization's value, needs only one request. It passes an integer for the first limiter and `None` for the second, then reads `limit.type` and `limit.value` from the returned group entry.

```python
import anthropic

client = anthropic.Anthropic()

changes = [
    {"type": "requests_per_minute", "value": 2000},
    {"type": "input_tokens_per_minute", "value": None},
]
entry = client.organization.workspaces.rate_limits.update(
    "rlt_01NwFawrTvAijwqn8AjKVBPS",
    workspace_id="wrkspc_01JwQvzr7rXLA5AGx3HKfFUJ",
    limits=changes,
)
print({limit.type: limit.value for limit in entry.limits})
```

The method is `client.organization.workspaces.rate_limits.update()`, from the Rate Limits API (Admin API; not on Claude Platform on AWS).